**Decision guide: matching a Qt task to Qt Development Skills**

A developer working on a Qt project can compare the task at hand with the areas that the Qt Development Skills plugin names in its Claude marketplace listing. The plugin supplies what the listing calls agentic engineering skills for Qt software development, and the questions below follow the three areas it mentions.

*Is the task to review code that already exists?* Code review is one of the listed skills, and it is described as covering Qt C++ and QML alike.

*Does new QML need to be written?* QML coding is a listed skill. Of the three areas, it is the only one described with QML alone rather than with the pairing "Qt C++/QML."

*Does the code need documenting?* Qt C++/QML code documentation is the third named area, and it applies to the same two kinds of code as review does.

*Can the result be used without checking it?* According to the listing, it should not be. The plugin's description states that the skills rely on AI and that they can make mistakes, and it instructs users to "Always double-check the output carefully." Whichever skill was used, the developer's next step is a careful check: reading review comments against the code they concern, going through generated QML, or confirming that documentation matches the code it describes.